Ahead of launch, the sole developer of an astronomy-club observing assistant wants proof that its long star catalogue is being served from the Claude API prompt cache. The checklist item reads "inspect the request builder".

Inspecting code cannot settle it. The `cache_control` markers may look right while a changed model, tool list, request setting or earlier message restarts the cache at run time. Cache hits are verified from usage data, which shows whether real calls are reading the cache. The checklist item should say to run real conversations and check the usage for cache reads.

The same data is worth watching after launch. If cache reads fall and no cause is visible, Cache Diagnostics is the tool to reach for, because it shows what changed. The developer can then hold that part of the request steady or move to an append-only form.